**My pipeline measures text in characters, not tokens. Roughly how many characters fit in Claude Fable 5.2?**

Around 2.5 million Unicode characters. The context window of Claude Fable 5.2 is 1M tokens, and on the current tokenizer (the component that splits text into tokens) that equals roughly 2.5M characters or 555k words. This tokenizer was introduced with Claude Opus 4.7.

If any of your sizing constants date from models before Claude Opus 4.7, revisit them. Those models fit about 750k words into 1M tokens, so an old word limit will overestimate what Claude Fable 5.2 can hold. You may also see 200k tokens described as roughly 150k words, which follows that same older ratio. All of these conversions are approximate.